`phone:write` and `phone:write:admin` are two Zoom classic OAuth scopes, the named permissions that a Zoom app requests. Both appear in the classic scopes reference of the oauth skill in the Zoom plugin, a Claude plugin kept at `partner-built/zoom-plugin` in the anthropics/knowledge-work-plugins repository. That reference describes `phone:write` as "View and manage your phone information". It describes `phone:write:admin` as "View and manage all users' phone information". The wording differs only in whose phone information is covered.